Family historians upload decades of transcribed letters to a genealogy app, which builds a timeline from them. On Claude Haiku 4.5, the developer cuts big collections into pieces and stitches the partial timelines together, because a whole archive doesn't fit in one request.

Claude Haiku 4.5, the previous-generation Haiku that is still served, has a 200K context window (the most input a request can hold) and 64K max output. Claude Haiku 5.5 raises these to 1M context and 128K max output, so far larger collections fit whole. Its newer tokenizer counts the same text as about 30% more tokens, and prompts above 100K tokens are billed at its higher rate.

The Models API reports live limits. In the Python SDK:

```python
for m in client.models.list():
    print(m.id, m.display_name, m.max_input_tokens, m.max_tokens)
```